**The `argument-hint: [project-name]` example**

The command-development skill in Anthropic's plugin-dev plugin gives this example of a Claude Code slash command that takes an argument and also asks questions:

```markdown
---
argument-hint: [project-name]
allowed-tools: AskUserQuestion, Write
---

Setup for project: $1

Now gather additional configuration...

Use AskUserQuestion for options that require explanation.
```

The YAML frontmatter names the expected argument, a project name, and lists two tools, AskUserQuestion and Write. In the body, the positional argument `$1` supplies the project name. The command then gathers additional configuration with AskUserQuestion, the tool that asks the user questions with described options.